Every line in the IAM policy drafted for a solar installer's site-survey assistant concerns storage, workspaces, keys or the console. The engineer built it by collecting Anthropic-related actions and believes it is complete. Nothing in it touches AWS STS.

That is the gap. The IAM principal used to set up Enterprise Frontier Safeguards (EFS, in beta) on Claude Platform on AWS also needs two AWS STS actions:

- `sts:GetWebIdentityToken`
- `sts:TagGetWebIdentityToken`

A principal with the `AnthropicFullAccess` policy already has both, because that policy includes them. With a policy of your own, you must grant both actions yourself; one of the two is not enough. They are required in addition to the `aws-external-anthropic` actions that a custom policy allows on `Resource: "*"`, such as `RegisterAccountExternalStorage` for connecting a storage destination.